**`max_list_cost` limits new work, not the final cent**

`max_list_cost` bounds the new work that a Claude Managed Agents (beta) session can start, and it is not an exact stopping point. With a cap of `"50"` (50 cents), the session can pause showing a `list_cost` of `"53"`, which is expected and not a billing error. Model spend past the cap is at most one model request per thread. Tool calls in that request's response still run, and their web searches and running time also count.